**Somebody at my company disconnected a vendor's app from our Claude billing, and the email doesn't say who. Is a name missing by mistake?**

No, that's how the message works. When a customer unlinks an app under Linked billing (beta, on Claude Platform), Anthropic emails the organization's Admin and Billing members and doesn't name the person who did it.

Those two roles are the ones that control linked apps. On the Linked platforms page of your Claude Console, an Admin or Billing member can see what the app has cost this month and set a spend cap, a monthly US dollar limit on what that app can bill you. Disconnecting takes three steps on the same page: click the app, click **Unlink**, and confirm in the dialog box.